Entries from the clinical-note-extract skill in Anthropic's anthropics/healthcare repository carry three fields that describe where a value came from and how it was written. `span` is the verbatim text of the clinical note, with enough context to be unambiguous, typically the containing phrase or sentence. `location` gives the section header, the approximate line, or both. `unit`, used for numeric values, is the unit as the note wrote it, and it is null when the note stated none.